makebox-ghl-commerce-finance is a skill packaged in MakeBox for GoHighLevel, a Claude marketplace plugin that connects the GoHighLevel CRM to Claude through MakeBox MCP. Its role is to review GoHighLevel products, invoices, payments and commerce information. The plugin's listing scopes that review to an authorized workspace and describes the skill's action with the verb "review".